# Test plan: streaming chat with client-side fallback across clouds

**Feature under test.** A Python chat backend streams Claude's replies and uses client-side fallback, the SDK middleware that retries a refused Messages API request on the next listed model. The feature is in beta on all platforms.

**Platform scope.** Deployments may run on any platform that offers the feature: Microsoft Foundry, Claude Platform on AWS, Amazon Bedrock, Amazon Bedrock (bedrock-runtime), Claude Models on Google Cloud (Google managed), Claude Models on Google Cloud (Anthropic managed), and the Claude API.

**Model scope.** Twelve models support it: `claude-haiku-5-5`, `claude-sonnet-5-5`, `claude-sonnet-5-6`, `claude-opus-5`, `claude-opus-5-5`, `claude-opus-5-6`, `claude-mythos-5`, `claude-mythos-5-1`, `claude-mythos-5-2`, `claude-fable-5`, `claude-fable-5-1` and `claude-fable-5-2`.

**Code path.**

```python
from anthropic import Anthropic, BetaFallbackState, BetaRefusalFallbackMiddleware

client = Anthropic(
    middleware=[BetaRefusalFallbackMiddleware([{"model": "claude-opus-4-8"}])],
)
state = BetaFallbackState()  # one per conversation

def reply(messages):
    with (
        state,
        client.beta.messages.stream(
            model="claude-opus-5-5", max_tokens=1024, messages=messages
        ) as stream,
    ):
        for text in stream.text_stream:
            print(text, end="", flush=True)
        return stream.get_final_message()
```

**Cases.**

1. *No refusal.* Text streams as usual, and the final message's `model` is the requested one.
2. *Refusal that is retried.* The fallback model's events arrive on the same open stream with no second stream opened by the application. The final message's `model` names the fallback model.
3. *Refusal that is not retried.* Some refusals don't get a retry in a stream. The backend must read the stop reason and show its refusal handling.

**Pass condition.** Logs take the serving model from the final message and not from the request, and the stop reason is inspected after every stream.